A lasting record of both the request and the decision comes from committing two files side by side: `intent.md`, holding the original idea, and `spec.md`, holding the requirements and design. Before that commit, the product owner confirms that the spec addresses the problem as stated and that every open question is either answered or carried forward. Concerns flagged by Claude are settled one by one with the relevant policy owner, ahead of any engineering look at the spec. Anthropic's AI-native SDLC playbook sets out this review in its Design stage.